`mail.username` and `mail.password` are optional on a self-hosted Claude Managed Agents server, unlike the required `mail.host`, `mail.from` and `mail.recipients`. Leaving both unset is a valid configuration, and it suits an SMTP server that needs no sign-in. Setting only one is the mistake to avoid: the server then can't send email, and there are cases in which it also doesn't start.